**Nobody has confirmed us for zero data retention. What happens when we send a request to Claude Opus 5.6 on Bedrock today?**

The outcome depends on your current retention setting. Without confirmation from Anthropic or AWS, Claude Opus 5.6 on Amazon Bedrock runs only in a data retention mode that keeps prompts and responses, such as `aws_review`.

- **Retention already on**, perhaps because someone enabled it to use Claude Fable: prompts and responses for Claude Opus 5.6 are retained as well.
- **Retention off**: Bedrock rejects requests to this model.

To get out of the second case, turn on 30-day retention. Open the Claude Opus 5.6 card among AWS's Anthropic model cards and follow the instructions there.